**MCP revision 2026-07-28 and delays on connectors**

MCP revision 2026-07-28 is the protocol revision that an MCP server serves in order to give Claude skills through the MCP Skills extension. Once a connector begins to serve this revision, its skills can take a day to show. A second delay affects later updates: a changed skill list can take hours to show in Claude chats. Developers testing a connector's skills should allow for both waits.